Version 12.41.0 is the minimum release of the Anthropic C# SDK for header-free access to the Claude Files API, which is out of beta. A project on an earlier release has to upgrade first, and any code that attaches the `files-api-2025-04-14` beta header to its requests should be moved off that header. After both changes, uploads and downloads run through the `Files` member of an `AnthropicClient`, written `client.Files`, and they carry no beta header at all.